Every cook at a restaurant group can change the shared prep notes, and the kitchen assistant on the Claude API must see each revision without the app depending on Claude to fetch it.

The app can insert the file read itself. After the next user message, it appends an `assistant` message with a `tool_use` block for a declared file-reading tool, then directly a `user` message whose `tool_result` has the matching `tool_use_id`:

```
user:       "What do I start on?"
assistant:  tool_use     id = read_a
user:       tool_result  tool_use_id = read_a   (notes, first version)
...
user:       "Anything new?"
assistant:  tool_use     id = read_b
user:       tool_result  tool_use_id = read_b   (notes, revised)
```

Both messages stay in the history. A revised file arrives as a new pair with a new `id`, not as a rewrite of the old result. This keeps text that others can edit inside a `tool_result`, where it belongs when the user would not expect Claude to trust it.